`session_id` on a successful deployment run in Claude Managed Agents (beta) identifies the active session that the scheduled deployment created. A deployment run is the record of one trigger attempt. To follow what the session does after it starts, track its events through the event stream or through webhooks. Webhooks also report at the deployment level: Deployment events cover lifecycle changes to the deployment, and Deployment run events cover the outcome of each scheduled run.